**Finding organization-level Claude Meetings work in analytics**

Work that Claude Meetings carries out on behalf of the organization, as opposed to on behalf of a user account, can appear in two places in the Claude API's beta Analytics API. Part of it falls under the `claude_code` product value, including work done before the organization's reports started showing the dedicated Meetings value. The dedicated value, listed in `BetaAnalyticsProductFilter`, is `claude_meetings`.